**Paying only for tokens while Claude runs code**

A research assistant built on the Claude API searches the web and then runs calculations on what it finds. Its bill for such requests can show input and output tokens with no added charge for the code execution tool calls. The condition is the web tool version in the same request: `web_search_20260209` or later for web search, or `web_fetch_20260209` or later for web fetch. One of the two is enough.